Full coverage of every system is not required to adapt Claude for commerce, the open-source blueprint for commerce agents on Claude. For a pilot, search and product details can be implemented while everything else is stubbed. For systems that the business does not have at all, the related tools and prompt lines can be removed from the agent. The mechanism for that removal is the blueprint's configuration flags.